A supply-chain monitoring agent stores every API response, and the records are cluttered with raw search blocks that nobody reads, since Claude's filtering code has already processed them. The developer wrote a cleanup script to strip them out.

The `response_inclusion` parameter of Claude's web search tool does this job in the Messages API. It requires `web_search_20260318` or later, and it controls how search result blocks appear when a completed code execution call in the same response consumed the result. The default is `"full"`. Setting `"excluded"` drops those nested `server_tool_use` and result block pairs entirely, which suits agentic workflows that don't need the raw search content.

```json
{
  "tools": [
    {
      "type": "web_search_20260318",
      "name": "web_search",
      "response_inclusion": "excluded"
    }
  ]
}
```